**After updating Claude Code, my `/code-review` results on Opus 5.5 seem to have lost the small stuff. Where did the minor comments go, and can I get them back?**

They are hidden on purpose. Claude Code 2.1.348 changed `/code-review` in the terminal and in the cloud so that, on Opus 5.5 and Fable running below max effort, it looks for missed bugs and hides minor findings. To see the hidden findings, pass `--include-nits` or `--include-pre-existing`, for example:

```
/code-review --include-nits
```

Claude Code's changelog limits the change to those two models, to effort levels below max, and to terminal and cloud use.